`claude plugin configure`, `claude plugin install --config` and `/plugin install` are three Claude Code commands that changed together in version 2.1.337. Each of them now refuses options for a plugin that the user's organization blocks. The first two are `claude` commands and the third is a slash command:

```
claude plugin configure
claude plugin install --config
/plugin install
```